Paying the lower rate for the long final answer while still getting a stronger model's guidance is the cost logic behind the advisor tool, a beta Claude API feature. The faster executor model produces the complete final output, and the more capable advisor model contributes only its advice. For budgeting, expect a typical advisor output of 1,400 to 1,800 tokens counting thinking, or 400 to 700 tokens counting text alone.